**A null where the organization kind should be**

A claude.ai organization on a plan other than Enterprise or Team is reported with `null` as its kind in the Claude Compliance API's List organizations response. Only Enterprise (`claude_enterprise`), Team (`claude_team`), and Claude Console (`claude_platform`) organizations have named values. Since Anthropic can introduce more, client code should give unknown strings the treatment it gives `null`. The field in question is `organization_type`.